A plant controller receives today's page in the chat with a note that the online version did not refresh. She expects an offer to try again that afternoon and finds none. The omission is deliberate in the Claude for Manufacturing plugin. A fallback run is one where the artifact publish tools are unavailable or a call fails, so the skill delivers the page in the conversation and says that the dashboard was not updated. On such a run, the plugin's `live-dashboard.md` tells skills never to say "updated," "published," "scheduled" or "shared." It also tells them never to offer to publish the dashboard "later" or "once X is confirmed." The reason given is that such an offer promises a run nobody has scheduled.